A Java service builds weekly shift rosters for a hospital cafeteria. For the hardest rosters, the response sometimes ends with no schedule in it at all. The service calls Claude Sonnet 5.6 at `max` effort, the highest level of the setting that controls how many tokens the model spends.

The output limit explains the empty result. On Claude Sonnet 5.6, thinking counts toward `max_tokens`, which the Java and PHP SDKs spell `maxTokens` and the C# and Go SDKs spell `MaxTokens`. The model can hit that limit before it starts answering, and this is especially likely at `max` effort.

Two fixes are available. The developer can lower `output_config.effort` to a level below `max`, or raise `maxTokens`, which can go up to 128,000 tokens. When the limit is large, the service should stream the response.